A finance team that wants to handle financial reports, budgets, cost allocation, country setup or a migration from another system while working in Claude can find a marketplace plugin built around the Arfiti finance system. Its listing says it bundles a connector to that system, the operating guide to its tools and the same procedures followed by Arfiti's own agents. That plugin is called Arfiti, and its page is claude.com/marketplace/plugins/arfiti.